"The economics hold whether the migration is large or small." That statement appears in Anthropic's customer case study on Caylent and concerns whether the savings from agent-driven database migration depend on project size. Caylent's team made it about a job for a software asset management company, where 257 Oracle objects were migrated by Caylent Accelerate, the consultancy's agentic delivery system.